**The Anthropic organization ID in CMEK setup**

The Anthropic organization ID used for customer-managed encryption keys (CMEK) with Google Cloud KMS is the UUID without the `org_` prefix. The person who creates the Cloud KMS key needs this value. It can be copied from two places: the Organization settings page in the Claude Console (`https://platform.claude.com/settings/organization`), or the **Organization and access** page under **Organization settings** in claude.ai.